The Tool Runner is a beta feature of the Claude SDKs that generates tool schemas automatically. A tool schema is the JSON Schema that describes a tool's inputs to Claude. What the Tool Runner derives it from depends on the language. Python uses function signatures, TypeScript uses Zod schemas, Java uses annotated classes, Go uses `jsonschema` struct tags, and Ruby uses `BaseTool` subclasses.